**The tool call shows up, but the MCP App doesn't load**

A developer testing their own MCP App (an app that renders in a Claude conversation with a Model Context Protocol tool call) may find the call listed in the chat while the app fails to render or load correctly. That combination is the usual way such a failure looks. To see the running app from the inside and match the symptoms to a known cause, the developer can open browser developer tools, which are available for Claude Desktop and for the Claude iOS app.